**Decision guide: should this Claude tool call be async?**

Async tools are a Messages API feature in which your application replies to a slow tool call immediately, lets Claude keep working, and delivers the actual result afterward. These questions help decide whether a given tool warrants it.

*How long does the tool take?* The feature targets custom tools that run for minutes: a test run, a build, or a job on another system. A tool that finishes in seconds is better served by an ordinary result. Delivering a result later usually adds one more request and one more response, so the plain approach is simpler for quick tools.

*What would the delay block?* Without async tools, a turn's results reach Claude only after the slowest call has returned, so a fast lookup issued next to a long build sits unread until the build ends. With an async call, Claude can spend that time using your other tools, reporting to the user, or replying to the user's next message.

*Can your application carry the bookkeeping?* The API does not manage the wait. It holds no connection open, measures no timeout, and gives no report of which calls are running. All it knows about a call's state comes from the conversation you send. Your code has to run the job, remember which calls are outstanding, wait, and send each result once it is ready.

*Is a beta opt-in involved?* Async tools require no beta header of their own.

A coding agent with a 4-minute test suite and other files to inspect is a good match. A lookup tool that answers in two seconds is not.